# Glossary: attestation metadata in Security posture results

These terms belong to the Compliance API endpoint `GET /v1/compliance/organizations/{organization_id}/security_posture`, where a control entry can carry an `attestation` object.

**`attested_by`**: The person who attested, given as a user ID only. It is filled for a key holding `read:org_audit`, or `read:compliance_org_data` paired with `read:compliance_user_data`. The ID equals the `actor`'s `user_id` on the attestation activity. List organization users supplies a name and email address for current members.

**`read:compliance_user_data`**: A scope that is insufficient alone; such a key gets 403 `permission_error`. That error usually means both `read:compliance_org_data` and `read:org_audit` are missing. By contrast, 401 `authentication_error` means the key is missing, unrecognized, or not a Compliance Access Key or Admin API key.

**`comment`**: Always `null` from this endpoint, even when the Security posture page displays a comment.

**`comments_status`**: A response-level field explaining `null` comments. The endpoint returns one of the first two values below, and the schema defines the rest.

- `not_enabled`: comments are not returned for the organization. An attestation may still have one.
- `not_permitted`: the key holds neither `read:compliance_user_data` nor `read:org_audit`, which also nulls every `attested_by`.
- `available`: comments were read, so `null` means there is none or it was saved moments ago.
- `requires_organization_key`: the key was created outside the organization, as a parent-organization key is. Every `comment` is `null`, and retries change nothing.
- `unavailable`: comments could not be read this time. A later request might succeed, although some causes last until the customer acts.

The list of values can grow. Handle any unrecognized value as `unavailable`.